**Q: I want to paste one of my MCP Inspector server entries into a bug report. `servers/show` redacts secrets, so it's safe to copy, right?**

Only partly. The MCP Inspector CLI can read a catalog without connecting to any server: `servers/list` lists the entries and `servers/show` displays one.

```bash
mcp-inspector --cli --catalog ~/.mcp-inspector/mcp.json --method servers/list
mcp-inspector --cli --catalog ~/.mcp-inspector/mcp.json --method servers/show --server my-server
```

`servers/show` redacts secret-bearing fields: `env` values, sensitive headers and OAuth client secrets. It does not scrub credentials embedded in a server `url`, such as userinfo or query tokens, and it does not scrub stdio `args`. Treat raw URL and `detail` fields as sensitive, and check them before pasting the output into an issue.